The Helm setup and the Docker Compose setup for Claude Enterprise MCP tunnels are also how the second install in a certificate option change gets built. Follow the one that you use from start to end, treating the work as another install of an existing tunnel. Apply the new certificate option, along with any `gateway.replicaCount` that you chose on Helm to stay within three tunnel clients (pods and hosts).